**Worked example: from a data question to a Qlik dashboard with Claude**

Suppose an analyst wants a dashboard and has added Qlik from the Claude Marketplace (claude.com/marketplace/plugins/qlik). That listing links Claude to the analyst's Qlik Cloud tenant for work on trusted, governed data and analytics. Its integration, Qlik MCP, gives Claude a set of tools whose names all begin with `qlik_`.

**Step 1: Find the data.** The analyst asks Claude to look for relevant material. The listing supports searching and exploring apps, datasets and data products.

**Step 2: Check it.** Before building anything, the analyst has Claude inspect what it found. Schemas, profiles and trust scores are all open to inspection.

**Step 3: Ask questions.** The analyst queries the data and narrows it with filters, phrasing both in natural language.

**Step 4: Build.** A dashboard takes shape as sheets, charts and KPIs are created.

Among the Qlik MCP tools, these eight relate to apps and dashboards:

```
qlik_create_app
qlik_describe_app
qlik_cancel_app_reload
qlik_create_sheet
qlik_add_chart
qlik_add_filter
qlik_clear_selections
qlik_describe_exclusion
```

Three of the names refer to an app: `qlik_create_app`, `qlik_describe_app` and `qlik_cancel_app_reload`. Two match the building step directly, since `qlik_create_sheet` names a sheet and `qlik_add_chart` names a chart. The verbs differ in a way worth remembering: apps and sheets take "create", while charts and filters take "add". The remaining names are `qlik_add_filter`, `qlik_clear_selections` and `qlik_describe_exclusion`.